# Briefing: What the Zoom Video SDK's Canvas API Handles, and What Raw Rendering Leaves to You

**Subject.** The Zoom plugin in Anthropic's knowledge-work-plugins repository compares the Windows Canvas API, in which the SDK renders to your window, with the Raw Data Pipe, in which your code receives YUV420 frames.

**Handled by the Canvas API.** The plugin credits it with hardware-accelerated rendering at the best quality, no artifacts, a 3-line subscription and automatic scaling on window resize. Aspect ratio handling is built in and selected by an argument to `subscribeWithView`. Two values fill the window: `ZoomVideoSDKVideoAspect_FullFilled` may crop edges, and `ZoomVideoSDKVideoAspect_PanAndScan` uses a smart crop. Two keep the whole picture: `ZoomVideoSDKVideoAspect_Original` letterboxes or pillarboxes without cropping, and `ZoomVideoSDKVideoAspect_LetterBox` shows the full video with black bars.

**Not available from it.** The Canvas API offers no raw frames, no custom effects and no AI/ML processing.

**The work it avoids.** The plugin attributes the Canvas API's better performance to skipping CPU-intensive YUV conversion. Its Raw Data Pipe example performs that conversion for every pixel, where `Y`, `U` and `V` are the pixel's samples and `yIndex` is its position:

```cpp
// ITU-R BT.601 conversion
int C = Y - 16;
int D = U - 128;
int E = V - 128;

int R = (298 * C + 409 * E + 128) >> 8;
int G = (298 * C - 100 * D - 208 * E + 128) >> 8;
int B = (298 * C + 516 * D + 128) >> 8;

// Clamp to [0, 255]
R = (R < 0) ? 0 : (R > 255) ? 255 : R;
G = (G < 0) ? 0 : (G > 255) ? 255 : G;
B = (B < 0) ? 0 : (B > 255) ? 255 : B;

// Store as BGR (Windows format)
rgbBuffer[yIndex * 3 + 0] = (unsigned char)B;
rgbBuffer[yIndex * 3 + 1] = (unsigned char)G;
rgbBuffer[yIndex * 3 + 2] = (unsigned char)R;
```

The arithmetic is all integer, each channel is held between 0 and 255, and blue is written first of the three bytes.